# Design note: why a compacted message thread is replaced by a new one

Our support agent stores conversations as Claude message threads (beta header `message-threads-2026-08-12`) and uses threshold compaction (beta header `compact-2026-01-12`), which summarizes the conversation when input tokens reach a trigger. This note records the constraints behind the restart logic.

**One accepted configuration.** A thread takes the `compact_20260112` edit only when `pause_after_compaction` is `true` and `instructions` is absent. Setting `trigger` is allowed. Anything else returns a 400 error. The supported form exists on the Claude API, Claude Platform on AWS, and Claude in Microsoft Foundry.

```json
{ "type": "compact_20260112", "pause_after_compaction": true }
```

**No in-place compaction.** Threads only grow, so earlier turns cannot be swapped for a summary. The response carrying the `compaction` block is not stored either, which rules out appending it and carrying on. The summary instead seeds a new thread, as its first `assistant` message.

**No resending is required.** The summary spans the entire conversation, including whatever the triggering request added. If that request delivered `tool_result` blocks, they are covered and need not be sent again.

**Optional verbatim tail.** Where exact wording of recent turns matters, we place those turns after the `assistant` message with the block and finish on a `user` message. For models with preserved thinking, the added turns omit their `thinking` and `redacted_thinking` blocks.

**Open risk: async tools.** An async tool call can still be running when compaction happens. A new thread built from the summary cannot accept the results that such a call delivers later, so the restart logic has to check for running calls before it creates the new thread.